A follow-up request in a conversation with Claude carries three things: the original user message, Claude's previous response and the new follow-up message. Without prompt caching, the feature that saves and reuses earlier processing, Claude reprocesses the original message all over again. It does so even though it analyzed exactly the same content moments earlier, because the work from the first request was discarded after the response was sent.